**Checking a new email-agent action template**

After writing an action template for the Claude Agent SDK's email-agent demo (anthropics/claude-agent-sdk-demos), a developer has two exports to look after. The `handler`, which carries out the clicked action, should be exercised thoroughly against edge cases as well as real user data. The `parameterSchema` inside `config`, which describes the action's inputs, should be explained clearly and accompanied by examples. The demo's Actions Specification (v2) lists these recommendations as its testing and documentation best practices.